**Updating a mounted repo in Claude Managed Agents: how do I refer to it? By URL?**

Refer to it by its resource ID. Every resource on a session in Claude Managed Agents (beta), such as a mounted GitHub repository, has an `id` field, written `ID` in the C# and Go SDKs. The value looks like `sesrsc_01ABC...`, and it is what you supply for updates such as rotating the repository's GitHub token.

There are two ways to obtain it. It comes back when you create the session, so you can save it then. If you didn't, list the session's resources:

```
GET /v1/sessions/{session_id}/resources
```

In the Python SDK, the matching call is `client.beta.sessions.resources.list(session.id)`.